**Q: Reviewing the Python paging sample in the fhir-developer skill of Anthropic's Claude for Healthcare plugin. My reading is that only the `self` link is unconditional. Correct?**

Correct. The example in the skill's pagination reference always adds `self`. It adds `previous` only when `_offset > 0`, using the offset `max(0, _offset - _count)`, which cannot go below zero. It adds `next` only when more results exist, using the offset `_offset + _count`. Here `_offset` is the starting index, `_count` is the page size, and `has_more` flags further results.

```python
links = [
    {"relation": "self", "url": f"{base_url}?{params}&_offset={_offset}"}
]

if _offset > 0:
    prev_offset = max(0, _offset - _count)
    links.append({"relation": "previous", "url": f"{base_url}?{params}&_offset={prev_offset}"})

if has_more:
    links.append({"relation": "next", "url": f"{base_url}?{params}&_offset={_offset + _count}"})
```